An MCP client that needs an access token for an MCP server has to learn which authorization servers are associated with that server, where their endpoints are, and which capabilities they support. Servers advertise the association, and clients work out the endpoints and capabilities through a defined process. Version 2026-07-28 of the Model Context Protocol (MCP) specification describes both halves under the name authorization server discovery.